Complaints of "no audio/video", "screen share problems" or "performance/cpu" in a Zoom Meeting SDK integration are classed as media issues. Requests to "hide meeting info", "hide passcode/invite URL" or "remove buttons" are classed as UI/customization issues. The classification comes from step five of "Meeting SDK Triage Intake (What to Ask First)", the checklist that the Zoom plugin for Claude provides for vague Meeting SDK questions.